**Q: Surely `received_at` on the claude-for-manufacturing intake form is just bookkeeping? I assumed a plain date would do, or that we could leave it blank.**

Neither is allowed. The intake form contract makes `received_at` a required header field, and its type is a timestamp with zone, so a bare date does not fit the field. The reason is that `received_at` drives quote turnaround, which is the metric that chain 1, RFQ to quote, ships against. That chain takes a customer's request for quote from `customer-inquiry-intake`, which emits the form, to `quote-build`, which consumes it. The header date that can be left null is a different one: `response_deadline` is typed as date or null and is marked "Degrades".